**Q: Exactly what data does Claude get from accounts I share? Full account numbers?**

For accounts you share through Personal Finance (beta; US only; Pro, Max, and Ultra plans), Claude can read:

- bank names
- account names, types, and last four digits
- balances and credit limits
- up to 24 months of transactions, each with amount, date, merchant, category, and the bank's description

Plaid, the network that connects Claude to your bank, passes along only the last few digits of each account number, usually four. There's one exception to keep in mind: if your bank puts a full number into an account's name or into a transaction's description, Claude may see it in that text.